Mid-turn consultation and phased background runs of many agents solve different problems in Claude Managed Agents, yet they are turned on in the same place and in the same manner. A developer who wants the first writes `advisor: {type: "enabled", model}`, which sets up the advisor. One who wants the second writes `workflows: {type: "enabled"}`, which sets up dynamic workflows. In both cases the entry goes inside the `multiagent` object on the agent, and `type: "enabled"` is the value that activates it.